**Reverse DNS notation in MCP metadata keys**

An implementation that owns the domain example.com and adds its own metadata keys under the Model Context Protocol (MCP) 2026-07-28 SHOULD begin them with `com.example/` rather than `example.com/`. That reverse DNS string has strict syntax: dot-separated labels closed by a slash. A label has to open with a letter, has to finish with a letter or digit, and may hold letters, digits and hyphens in between. This segment is the prefix of a `_meta` key. A valid key consists of the prefix, which may be omitted, followed by a name.